The `config` object of a self-hosted Claude Managed Agents environment holds a single field:

```json
{"type": "self_hosted"}
```

It marks the environment as one whose tools execute on infrastructure you control, and that is all it expresses. No sub-fields exist for pools, for capacity or for networking. Those matters are handled on your side, in the infrastructure where you run the container and the worker.